**Q: I expected plugin marketplace IDs to be UUIDs, but mine fail my UUID check. What format are they?**

They are strings with a `marketplace_` prefix, so a UUID check is the wrong test. In a response from the Claude API's List Plugin Marketplaces endpoint (`GET /v1/organizations/plugin_marketplaces`), the field looks like this:

```json
"id": "marketplace_01HxQ3v9KpZ2mTn8RwLc4Ys7"
```

A UUID does have a place on this endpoint, but for organizations: the `organization_id` query parameter takes an organization's UUID or its `org_`-prefixed ID. A marketplace's readable label, such as `engineering-tools`, is in the separate `name` field. The Plugins API that includes this endpoint is for Claude Enterprise organizations only, not Claude Platform (Claude Console) organizations or organizations with HIPAA readiness enabled.